`io.modelcontextprotocol/events` is the identifier of MCP Events, an official extension to the Model Context Protocol that is currently in Beta. With it, an MCP client subscribes to events that happen in upstream systems and passes arguments along with the subscription. When a matching event occurs, such as a new email, a push to a repository or a production incident, an agent can react to it. No user has to be present at that moment.